**What the MCP tunnel setup component leaves in `data/`**

The setup component is the `setup` service in the programmatic-access Docker Compose install of MCP tunnels on Claude Platform (research preview). After `docker compose run --rm setup` succeeds, it has stored the tunnel domain in `data/tunnel-domain` and the tunnel token in `data/tunnel-token`. Export the domain first, because the proxy config uses it. Export the token just before you bring the containers up.

```bash
# before writing config/mcp-proxy.yaml
export TUNNEL_DOMAIN=$(sudo cat data/tunnel-domain)

# before starting the stack
export TUNNEL_TOKEN=$(sudo cat data/tunnel-token)
docker compose up -d
```